# Worked example: pointing a `reports` profile at a new workspace

Mei uses the `ant` CLI, Claude Platform's command-line tool, on her laptop. The CLI stores each interactive sign-in under a profile, a named configuration that remembers an organization and a workspace. Her team's resources now live in a different workspace, and she wants her existing `reports` profile to follow them.

**Step 1: see what exists.** She lists the CLI's profiles, then reads the state of the one she cares about. The `--profile` flag names the profile to show.

```bash
ant profile list
ant profile get --profile reports
```

**Step 2: edit one key.** `ant profile set` takes a key and a value as arguments and changes that key in the named profile. The `wrkspc_01...` value stands for the full ID of the new workspace.

```bash
ant profile set workspace_id wrkspc_01... --profile reports
```

**Step 3: sign in again.** At this point the profile config names the new workspace, but the token Mei already holds remains scoped to the old one, so the CLI still sees only the old workspace's resources. A fresh sign-in under the same profile mints a token for the new workspace.

```bash
ant auth login --profile reports
```

**Step 4: confirm and tidy up.** A sign-in that names a profile makes that profile active, so commands that name no profile now use `reports`. Mei reads the `(active)` rows of the status output to check the credential and workspace, then returns to her usual profile.

```bash
ant auth status
ant profile activate default
```

The move therefore needs both step 2 and step 3. Stopping after step 2 changes the setting and leaves the token untouched.